A backend developer's notebook is nearly all code. Some cells appear with no lead-in, none says what the results showed, and where he did write prose, he spent it narrating simple lines and commenting on what each one does. A friend found it hard to follow.

The cookbook-audit skill in Anthropic's claude-cookbooks repository, which reviews notebooks against a rubric, names four code presentation anti-patterns, and his draft shows each: code blocks without explanatory text before them, no explanation of what was learned after running code, comments that explain "what" the code does, and over-explaining obvious code. The skill's reason for the third is that code should be self-documenting, helped by meaningful variable names. Its preferred pattern is context before code, insights after code, and comments that explain "why". He adds a lead-in to every cell, a takeaway after it runs, and trims the narration.